# What an Aggregate Eval Score Hides

An eval score compresses many attempts into one figure. The final report of `/claude-api hillclimb`, the workflow for improving a Claude-powered app against a fixed eval, includes several items that recover what the compression loses.

The first loss is the cause of failure. A zero may record a refusal, an error in the harness or in serving, a timeout, or a true capability miss. Where causes are mixed, the report supplies a failure taxonomy, a count for each class, because a lone failure rate treats them as identical.

Cause matters even more when the loop compares models. Suppose the harness rejects a tool-calling convention that only one of the models uses. That model collects zeros the other never faces, and the apparent gap reflects a harness bug instead of a difference in capability. Failures are therefore classified per model first, and the gap is quoted both with the affected attempts and without them.

A second loss is scope. A score describes the model it was measured on, and failures vary by model, so a win is not assumed to transfer. If the tuned artifact will serve several models, the winning version gets one more run on each of the others ahead of any recommendation, and every model's numbers appear separately.

The third loss is the behavior itself. A higher number does not show what a better answer looks like. Two or three transcript pairs fill that role: each places the baseline's response and the winner's response to an identical prompt side by side, on cases selected to exhibit the behavior the changes targeted.